**Our analysts spend half their week building one-off dashboards, and someone told me L'Oréal had the same headache. What was the situation there?**

It was similar. According to Anthropic's "The Enterprise AI Transformation Guide for Retail," L'Oréal's traditional approach required building custom dashboards for each ad-hoc question, which created bottlenecks that slowed decision-making. The guide describes L'Oréal as the world's largest cosmetics and beauty company, operating in over 150 countries with 37+ international brands. Its teams needed sophisticated analysis for complex financial and analytical tasks across skincare, haircare, makeup and fragrance. The company deployed Claude to transform how 44,000 employees access and analyze business data.